A backend developer has found the exact line in `src/anthropic/resources/messages/messages.py` that he wants to change in anthropic-sdk-python. Before editing, he needs to know whether a person wrote it or the SDK's code generator did.

He compares the file with the generator's own output. Its SHA is in the `Stainless-Generated-From: <sha>` trailer that every generator-produced commit carries. He fetches that commit and diffs the file against it:

```sh
git fetch origin <sha>
git diff <sha> -- src/anthropic/resources/messages/messages.py
```

Lines that appear only on his side are custom code, because the generator's commit has no custom code in it. If the line he wants to change is present in the generated commit, the fix probably belongs in the generator.